How can a museum's exhibit team tell which graphics in a shared folder came from Claude? The developer of their content tool has been adding "-ai" to file names, and the suffix disappears whenever someone renames an image.

On the Claude API, some generated files arrive with a signed credential already attached. Supported image, video and audio files that Claude produces with the code execution tool carry signed C2PA Content Credentials when they are downloaded through the Files API. Files created by skills are included. The tool fetches a file as usual, here with the Python SDK, using the `file_id` from the `bash_code_execution_tool_result` content block:

```python
file_content = client.files.download(file_id)
file_content.write_to_file("exhibit_map.png")
```

The conditions matter. The credential applies on the Claude API, to supported image, video and audio files, and to files that Claude produced. Images that the museum uploaded itself cannot be downloaded through the Files API at all.